Each Monday, a script at a furniture retailer prints the message batches that its catalog-tagging jobs submitted to Claude. The C# author noticed that the printout stops after the first group of results and began writing a loop to fetch the rest.

The Anthropic C# SDK returns such lists in pages, and the page object has a `Paginate` method that makes the loop unnecessary. It returns an `IAsyncEnumerable`, .NET's asynchronous sequence type, and fetches further pages automatically as they're needed. The script sees one run of items across all pages:

```csharp
using System;

var page = await client.Messages.Batches.List(parameters);
await foreach (var item in page.Paginate())
{
    Console.WriteLine(item);
}
```

Here `client` is an `AnthropicClient` and `parameters` holds the list request's parameters. `Paginate` fits jobs that want every result and have no use for page boundaries.